Expiry tracking for a Claude Enterprise MCP tunnel is assigned to the organization that runs the tunnel. Three things have to be replaced in time: the connect token, which authenticates the tunnel client's outbound connection; the server certificate, which Anthropic verifies for the proxy; and the certificate authority (CA), against which that server certificate is checked.